**Q: A teammate mentioned that claude-cookbooks has a notebook about a harness that improves itself from human feedback. I checked the top of `patterns/agents` and didn't spot the file. Where is it?**

It is one directory further down. The notebook is titled "Build a Self-Improving Harness from Human Feedback" and is part of the Building Effective Agents Cookbook in the `anthropics/claude-cookbooks` GitHub repository. Its path relative to `patterns/agents` is:

```
self_improving_harness/self_improving_harness.ipynb
```

Of the six Jupyter notebooks linked under "Getting Started" in the cookbook's README, this is the last one listed and the only one whose link points into a subfolder, `self_improving_harness`.